A different role, adjusted key creation settings, or a service account key made on your workload's behalf can each unblock you when the Claude Console won't let you create a Developer API key. All three come from an organization admin. The signs that you need to ask one are a message that you lack permission, or a **Create key** button on the API keys page that is absent or disabled.